A language-tutoring app already launches one container per lesson from a command-line poller, and now plans to give the agent lasting notes on each learner's vocabulary. Must the poller be thrown away?

It can stay. In self-hosted Claude Managed Agents, the `ant` CLI worker does not mount memory stores: such a session still runs, but `/mnt/memory/<store-name>/` holds nothing and nothing syncs back. The fix keeps `ant beta:worker poll --on-work` on the host and runs the SDK worker inside each sandbox. There `handle_item()` services the one already-claimed item and needs no arguments, falling back to environment variables such as `ANTHROPIC_WORK_ID` and `ANTHROPIC_WORK_SECRET`. In Python, inside an async function:

```python
worker = EnvironmentWorker(
    client,
    environment_id=environment_id,
    environment_key=environment_key,
    workdir="/workspace",
)
await worker.handle_item()
```

Memory stores need a Linux or macOS host with a writable `/mnt/memory`.